**Why one concept ends up on several nodes**

When a graph is built straight from extracted names, "Armstrong" and "Neil Armstrong" become two nodes, and so do "NASA" and "National Aeronautics and Space Administration". The result is fractured, with the same person or organization scattered over disconnected pieces. This happens because different documents name the same thing differently, and per-document extraction (done with `claude-haiku-5-5` in Python in the Claude Cookbook knowledge graph guide of March 23, 2026) returns those variants. The step that merges them before the graph is assembled is called entity resolution.